**Could a beta flag be hiding my customer's EFS status?**

*Our Go client sends a `user-profiles-` beta on every call, a habit from an earlier integration. A customer who should have an Enterprise Frontier Safeguards status shows none. I assumed betas only ever add fields.*

Some of them leave fields out. Certain betas whose names start with `user-profiles-` omit `programs` (`Programs` in C# and Go), the object that holds the Enterprise Frontier Safeguards (EFS) status `programs.efs` (`Programs.Efs` in C# and Go).

That is why the first diagnostic step for an unexpectedly empty status is to read it again: retrieve the individual user profile without any beta whose name starts with `user-profiles-`. If the status is still empty, and the customer didn't apply to Anthropic directly, go on to check whether they were marked as eligible.